Students paste scholarship essays into a Claude Opus 5.6 helper and say things like "trim this to 500 words." The developer needs those limits respected, but worries that a rule to aim low would gut the essays.

Anthropic's sample system prompt text for strict limits covers this:

```text
When you're given a maximum word or character count, by the user or in these instructions, aim for about 70% of it, because your replies come out longer than you estimate. When you edit the user's own text or write a piece for a form or application, stay just under the limit instead. A limit given with one request covers only that reply, and one set for the whole conversation holds for later replies until the user asks for something longer. Go over a limit rather than leave out safety information.
```

The 70% target has two exceptions. Edits of the student's own text, and pieces for a form or application, should land just under the limit. Safety information takes priority over any limit.

Scope is defined as well. "Trim this to 500 words" applies to that one reply. "Keep every answer under 100 words" lasts until the student asks for something longer.